**Q: I'm new to Claude Code plugins. Someone told me I can catch a broken `.claude/my-plugin.local.md` just by counting the dashed lines in it. Is that right?**

Yes, as a check of the frontmatter structure. Frontmatter is the YAML block at the top of the file, enclosed by two `---` marker lines. The parsing guide in the plugin-settings skill of the plugin-dev toolkit (anthropics/claude-plugins-official) counts those lines and rejects the file when fewer than 2 are found:

```bash
MARKER_COUNT=$(grep -c '^---$' "$FILE" 2>/dev/null || echo "0")

if [[ $MARKER_COUNT -lt 2 ]]; then
  echo "Invalid settings file: missing frontmatter markers" >&2
  exit 1
fi
```

`$FILE` is the path to the settings file. The guide validates the field values themselves with separate checks.